"Will anyone warn us before the money runs out?" A wholesale florist puts the question to the maker of an order-note summarizer, who is drafting an FAQ entry in reply.

The summarizer bills Claude usage to the florist's own Claude organization through Linked billing, which is in beta on the Claude API. Anthropic emails the customer's Admin and Billing members at these three moments, among others:

- The connection is made.
- The customer unlinks the app.
- Spend reaches 80 percent of the app's spend cap, the monthly limit on what the app can bill the customer.

With a $200 USD cap, the third email corresponds to $160 USD of spend. The FAQ entry should name the recipients too, so the florist knows to check with the people who hold the Admin or Billing role.